A developer builds a price-monitoring agent for bicycle parts. They expect it to guess product page addresses from part numbers and open them directly. The supplier's domain is allowed, yet the guessed pages do not open.

In Claude Managed Agents (beta), the `web_fetch` tool opens only URLs that have already appeared in the session. An address that has not appeared there is out of reach, even on a permitted domain. The fix is to make sure the exact product URLs appear in the session before the agent needs to fetch them.

This rule adds to the other limits on `web_fetch`, which runs on Anthropic's servers. The tool's domain list applies, as do the organization's web search and web fetch settings in the Claude Console. In a `limited` cloud environment, the environment's allowed hosts apply as well.